**Web search returns nothing in my Claude Managed Agents session**

*My agent has web search and web fetch enabled, yet both come back empty. The environment uses `limited` networking with no hosts listed. Those tools run outside the sandbox, so the network config shouldn't matter, right?*

It does matter, and it explains the empty results. You're correct that web search and web fetch run outside the sandbox. Even so, in Claude Managed Agents (beta), an environment with `limited` networking applies its `allowed_hosts` list to both tools. When that list has no hosts, they return no pages and no search results.

The fix is to add the hosts your agent needs to the list. Its spelling varies by SDK language: Java and PHP use `allowedHosts`, C# and Go use `AllowedHosts`, and otherwise the name is `allowed_hosts`.